Three configurations currently rule out the new unified Claude experience for an Enterprise organization: customer-managed encryption keys (CMEK), the HIPAA-ready configuration, and zero data retention (ZDR). Members there continue with chat and Cowork unchanged. Support for CMEK is planned for a later release, while support for HIPAA is expected once general availability has passed. For now, admins in these organizations have no way to enable Chat and Cowork unified.